**Q: We just configured SSO for Claude. Do I still have to create an account for each employee, and what seat will they land in?**

With just-in-time (JIT) provisioning, you don't create accounts by hand. Assign the person to the Anthropic app in your Identity Provider, and their account is created automatically the first time they log in through single sign-on.

The seat depends on your plan. Where a plan has several seat types, the user receives the highest one available at that first login. On a single-seat Enterprise plan, they get the Enterprise seat. Admins and above can change seat types afterward in Organization settings > Members. An Owner or Primary Owner must make sure seats are available before new users can be provisioned.